**Auto mode and `rm` in Git Bash on Windows**

Auto mode in Claude Code was improved on Windows in version 2.1.358. The change concerns an `rm` command in Git Bash whose target isn't written out, such as this one:

```bash
cd out && rm -rf *
```

From that version, auto mode checks such a command instead of asking the user or refusing it.